`agent_toolset_20260401` is the `type` of the agent toolset entry in a Claude Managed Agents agent's `tools` array (beta `managed-agents-2026-04-01`). The entry below sets the `auto` permission policy in `default_config` and disables `web_fetch` and `web_search` in `configs`. Under `auto`, a call can pause for approval: answer `deny` when nobody is watching, and never `allow` every paused call.

```json
{
  "type": "agent_toolset_20260401",
  "default_config": { "permission_policy": { "type": "auto" } },
  "configs": [
    { "name": "web_fetch", "enabled": false },
    { "name": "web_search", "enabled": false }
  ]
}
```